**Eight subagents for eight kinds of failure**

Eight subagents reviewing for 8 categories of common failure modes were part of the preparation for porting Bun from Zig to Rust with Claude Code. The categories came from the intuition of Jarred Sumner, who ran the migration. To settle ambiguous areas, he talked them through in a chat with Claude and formed a policy for each one. Those policies made up the migration's rulebook, the guide to translating the code, as Anthropic reported in July 2026.